**Q: Curious about git: with a self-hosted Agent Proxy, can our repo or branch names end up in records on Anthropic's side?**

They can. For both claude.ai/code sessions and Claude Tag sessions, Anthropic can keep records with identifiers for fetches, pushes, and pull requests that go through Anthropic-managed git. Fetch and push records can include a hash of the repository name. Pull request records include the repository and branch names themselves.

The fetch, push, and pull request records don't follow your organization's data retention period. Apart from git activity, Anthropic can also keep records with identifiers for credential sign-in failures and for the tokens it issues for model calls.